Every failed Claude call in a veterinary clinic's reminder service goes to the same alert channel with the same wording. The on-call engineer wants the cases where the Claude API answered with a failure status to stand apart from the rest.

The Anthropic Go SDK marks those cases by type. When the API returns a non-success status code, a call such as `client.Messages.New()` returns an `*anthropic.Error`, which `errors.As` finds:

```go
_, err := client.Messages.New(context.TODO(), params) // params is an anthropic.MessageNewParams
if err != nil {
	var apierr *anthropic.Error
	if errors.As(err, &apierr) {
		fmt.Println("API responded:", apierr.StatusCode, apierr.RequestID)
	}
}
```

After a match, `apierr` carries the `StatusCode`, the `*http.Request`, the `*http.Response`, the JSON of the error body and the `RequestID`, so the alert can be specific. Errors that don't come from the API have other types and skip the inner branch.